# Reusing the Amazon Bedrock host-profile steps on another provider

From Claude Desktop 20.12914.0 on, the steps that set up an AWS profile on an SSH host are no longer limited to Amazon Bedrock. An administrator follows them unchanged apart from permissions, which come from the second provider, Claude Platform on AWS. A different path applies when the deployment uses in-app AWS sign-in through IAM Identity Center: whichever of the two providers is configured, each user then signs in on the host.